Contents can be automated, but the switch cannot. An organization's network tooling is able to fetch and overwrite the ranges in its IP allowlist, and what it edits is the list found on the Claude Console or claude.ai settings page, not a separate copy. Enabling or disabling the allowlist stays with someone who manages it, for example an admin or an owner, working in settings. The interface with this division of labor is the Claude Admin API's IP allowlist feature, currently in beta.